An implausibly large internal rate of return on a private fund is to be flagged as the product of an early or unusual cost basis. Related precautions are to check first whether the platform delivered the IRR as a decimal fraction, to label figures as net or gross, and to keep the two kinds out of the same comparison. No quarterly IRR exists to report, because returns run from inception, and none is to be built from period data. Claude receives these instructions from `/alts-brief`, a skill in Anthropic's Claude for Financial Advisors plugin.